Keeping Claude inference in the US used to be an all-or-nothing choice for a whole organization: one opt-out from global routing sent every request to US-based infrastructure. The decision can now be narrower. A single API call to a Claude 4.6 or later model states its own geography, and a workspace can set a policy that binds all of its keys. The call does so with `inference_geo` (`"us"` or `"global"`), and the workspace with `allowed_inference_geos` and `default_inference_geo`.